Dmitri's MCP client already answers server questions by sending the original tool call again. Now a long invoice-processing job has paused with a question that looks familiar, and he plans to reuse the same retry code.

That code does not fit. Retrying the original method is how SEP-2322 multi round-trip requests work in the Model Context Protocol (MCP). The paused job is a task, the asynchronous handle defined by the Tasks Extension proposal SEP-2663 (created 2026-04-27, status Final). A task's `inputRequests`, the server's outstanding requests to the client, share structural similarities with SEP-2322 requests but are a distinct mechanism. They are surfaced through `tasks/get` and fulfilled through `tasks/update`, not through retries of the original method. Dmitri reads the question from the poll response, then sends the user's answer in `inputResponses` on a `tasks/update` request for the same `taskId`.

SEP-2663 records the accepted design, and later changes live in the current MCP specification.